Rehearsing to a bathroom mirror tells a chemistry doctoral candidate nothing about whether his explanation of reaction kinetics makes sense to anyone else, and his labmates are too busy to listen.

Claude's voice mode on a mobile device suits this kind of practice. It transcribes the presentation as he delivers it out loud, and Claude gives feedback, so unclear explanations are caught before the actual talk. He sets up the rehearsal with a request such as: "I'm going to present my main findings as I would during the actual presentation. Tell me if my explanation is clear, if I'm missing important nuances, or if I should emphasize different aspects." Then he speaks through the findings on his phone and uses Claude's comments on clarity, nuance and emphasis to revise his wording.